`managedMcpServers`, the Claude Code managed setting that provides remote MCP servers to all users (v2.1.259 or later), isn't combined across admin sources by default. An admin source is a settings location the administrator controls, such as server-managed settings or a managed settings file. When an organization uses several, Claude Code picks one by rank and takes its servers from that source alone. Providing the servers from every admin source requires the administrator to merge the sources.